Billing thresholds, the approval chain and the person who signs off above the user are the topics for someone at a midsize or large law firm. Someone practicing in-house gets a different set: when a matter goes to the business, who serves as general counsel or chief legal officer (GC/CLO), and what the escalation matrix looks like. Claude is directed to choose between these question sets by the practice-setting branch of `cold-start-interview`, a skill in Anthropic's product-legal plugin (GitHub repository anthropics/claude-for-legal).